`secret` is the per-session credential on a work item in a Claude Managed Agents self-hosted sandbox. Always pass it to the item handler, because it lets the worker mount the session's memory stores. If it is left out, sessions that have memory stores attached fail at claim time. The argument in each SDK:

| Language | Argument |
|---|---|
| Python `handle_item` | `work_secret=work.secret` |
| TypeScript `handleItem` | `workSecret: work.secret` |
| Go `HandleItem` | `WorkSecret: item.Secret` |